**Q: I'm rewriting an SDK-based Claude Tag API script as shell commands with cURL. What was the SDK adding that I now have to add by hand?**

The SDK was sending `anthropic-version` and `anthropic-beta` for you. With cURL, every request to the Claude Tag API (beta, Claude Enterprise organizations only) needs those two headers plus your key in `x-api-key`:

```bash
-H "x-api-key: $ANTHROPIC_API_KEY" \
-H "anthropic-version: 2026-10-21" \
-H "anthropic-beta: experimental-claude-tag-2026-10-21"
```

A request that has a JSON body also carries `content-type: application/json`.

Take care with the beta header. When it's left out, every request returns `404`, as if the endpoint didn't exist, which is easy to mistake for a mistyped path.